To have Anthropic refresh OAuth tokens ahead of expiry and substitute secrets at runtime for a Claude Managed Agents (beta) session, the session-create request has to point at stored credentials through `vault_ids: ["vlt_..."]`. Those IDs name vaults. Two SDK client calls come before the session is created, the first making the vault and the second adding a credential to it:

```
client.beta.vaults.create(...)
client.beta.vaults.credentials.create(...)
```